**Triage guide: is a finding after a model switch a harness bug or a routing cost?**

Teams that route one Claude API conversation across several models see preserved-thinking findings around each switch. Two checks produce them. The model check asks whether the current model reads `thinking` blocks from the model that produced them. The prefix check asks whether the conversation before each block is unchanged.

Sort every finding into one of two shapes.

**Shape 1: the conversation went to a model that cannot read its thinking.** The report is `model_binding_mismatch`. The blocks are dropped and the request still returns 200. This is the cost of a routing choice, and it is not a harness bug.

**Shape 2: the switch triggered an edit to earlier content.** An example is a fallback banner written into the system prompt and left there. This shape is the harness bug.

Be careful before closing a ticket as shape 1. The model check runs first, and a block that fails it is never judged by the prefix check. A request that moves down to an older model unable to read the blocks, and edits earlier content at the same time, therefore reports `model_binding_mismatch` alone. That holds even with `prefix_mismatch_behavior` in `"error"` mode.

The concealment lasts one request. On the next Claude Fable 5.1 turn, the edit appears as an ordinary prefix break:

| Mode | Result on the next Claude Fable 5.1 turn |
|---|---|
| `"error"` | 400 |
| `"drop_block"` | `prefix_binding_mismatch` |

For that reason, triage must scan and measure all turns of a mixed-model conversation. Looking at the switch turn alone can misfile shape 2 as shape 1.